Every quarter, a finance manager at a hotel group copies the company's budget layout into a fresh workbook by hand, then describes the layout to Claude and fixes whatever comes out slightly different. Her colleague in marketing does the same with the branded slide design.

Both can build a skill, a reusable package of knowledge and workflows for Claude, around their specific template. When a skill is built with a particular Excel or PowerPoint template, Claude for Excel and Claude for PowerPoint can load that template exactly into the file that is currently open. Skills enabled in Claude settings are available in these Microsoft 365 add-ins, so the manager enables her skill, opens her workbook, and either describes the task or types `/` in the sidebar to select the skill.